Two identical rows keep turning up in the trace table behind a car-rental support bot, and now and then a request has no row at all. The developer suspects a bug in his ingestion job.

Both symptoms fit how the Claude API delivers OpenTelemetry spans to a destination, the OTLP endpoint registered to receive them. Delivery is at least once, so a destination can receive the same span more than once. It is also best effort: a span can be lost before delivery, and the API can't send a lost span again.

For the repeats, he removes duplicates using the trace ID and span ID together, keeping one row per pair. The gaps can't be filled by asking for a resend, so his reports have to allow for a request whose span never arrived.